To answer a student at the right level, an AI assistant needs to know who that student is. Age, classes, teachers and learning needs all come from an integration with school management systems in the case of RileyBot, the K-12 assistant built on Claude. According to Anthropic's case study, this integration allows Claude within RileyBot to suit its responses to the student's age, accommodate learning needs, and steer the student toward an answer instead of handing it over.